**Using `PostgresSessionStore` with `query()`**

`PostgresSessionStore` is the Claude Agent SDK for Python's reference Postgres implementation of `SessionStore`, the transcript storage protocol. After copying it into your project, create an `asyncpg` pool, pass it as `pool`, and await `create_schema()`, which runs an idempotent `CREATE TABLE IF NOT EXISTS`. The store then goes to `query()` through `ClaudeAgentOptions(session_store=store)`.

```python
import asyncpg
from claude_agent_sdk import ClaudeAgentOptions, ResultMessage, query

from postgres_session_store import PostgresSessionStore

pool = await asyncpg.create_pool("postgresql://...")
store = PostgresSessionStore(pool=pool)
await store.create_schema()  # idempotent CREATE TABLE IF NOT EXISTS

async for message in query(
    prompt="Hello!",
    options=ClaudeAgentOptions(session_store=store),
):
    if isinstance(message, ResultMessage) and message.subtype == "success":
        print(message.result)
```